`TableStyle` in reportlab holds a list of styling entries that `table.setStyle(...)` applies to a `Table`. Every entry is a tuple made of a command name, a start cell, an end cell and the values for that command. The sample sales table in the pdf skill's REFERENCE.md, part of Anthropic's anthropics/skills repository, uses three ranges: `(0, 0), (-1, 0)` for the header row, `(0, 1), (-1, -1)` for the body rows, and `(0, 0), (-1, -1)` for the whole table.

```python
from reportlab.platypus import Table, TableStyle
from reportlab.lib import colors

table = Table(data)  # data is a list of rows
table.setStyle(TableStyle([
    ('BACKGROUND', (0, 0), (-1, 0), colors.grey),
    ('BACKGROUND', (0, 1), (-1, -1), colors.beige),
    ('ALIGN', (0, 0), (-1, -1), 'CENTER')
]))
```